**Q: I looked under `context.emailAPI` in the Claude Agent SDK email-agent demo for archiving and sending and found only lookups. Are action handlers read-only?**

No. Those operations sit directly on `ActionContext`, the capabilities object passed to an action's TypeScript handler. The methods `archiveEmail`, `starEmail`, `unstarEmail`, `markAsRead` and `markAsUnread` each take an email ID. `addLabel(emailId, label)` and `removeLabel(emailId, label)` take a label as well. All seven return `Promise<void>`.

For outgoing mail, `sendEmail` requires `to`, `subject` and `body`, accepts optional `cc`, `bcc` and `replyTo`, and resolves to `{ messageId }`.

```typescript
await context.addLabel(params.emailId, "urgent");
await context.archiveEmail(params.emailId);

const { messageId } = await context.sendEmail({
  to: params.recipient,
  subject: "Payment reminder",
  body: "Invoice #2024-001 is 15 days overdue."
});
```